**Launch checklist: before enabling dynamic workflows on a Managed Agents agent**

Dynamic workflows (Claude Managed Agents, beta) is switched on with the `workflows` setting in the agent's `multiagent` block. The agent can then write programs that run many agents, each in a session thread. Confirm these items first.

- [ ] **Every tool tolerates a repeat.** Call each tool twice with identical input and check that the second call does no harm. One run can assign several threads to the same piece of work.
- [ ] **The session agent's toolset suits every inline agent.** Agents that a workflow defines itself draw their tools, MCP servers and skills from the session agent's set. They receive all of it, though the API gives no guarantee, so plan for full access without depending on it.
- [ ] **Permission policies are correct.** They stay in force when an inline agent uses the tool.
- [ ] **Model and credentials are the intended ones.** Inline agents run on the session agent's model and use MCP servers with the credentials that the session resolves.
- [ ] **Records capture agent versions.** For agents named in the `predefined_agents` list of `workflows`, and for listed subagents, the thread's `agent` field reports `id` and `version`. Store both.
- [ ] **The tool-call handler listens in the right place.** Tool calls from a run's threads are answered from the primary stream, the session's own event stream.
- [ ] **Thread viewers are reused.** Existing code that lists, reads or streams child threads works on a run's threads as well.
- [ ] **The stop button talks to the agent.** A run's threads are stopped by asking the agent to stop the run.